After tightening her agent's options to `["user", "project"]`, a mobile developer named Solveig notices that the notes she keeps in `CLAUDE.local.md` no longer influence the agent.

Those notes belong to a third source in the Claude Agent SDK, called `"local"`. With `<cwd>` as the working directory, it loads `CLAUDE.local.md` from `<cwd>` and its parent directories. It also loads `.claude/settings.local.json` from `<cwd>/.claude/`, and that file can also load from the repository's root when `<cwd>` is inside a git repository.

Solveig adds the source to the TypeScript options that she passes to `query()`:

```typescript
options: {
  settingSources: ["user", "project", "local"],
  allowedTools: ["Read", "Edit", "Bash"]
}
```

Python calls the option `setting_sources`. Removing the option altogether gives the same result, since omitting it is equivalent to listing all three sources.